A customer-support chatbot for a bike-rental company starts getting 503 responses from the Claude Messages API. The developer's error handler discards every failed message, so riders' questions vanish. The error code in each response is `cmek_key_unreachable`.

This code relates to the workspace's customer-managed key (CMEK), the key the company keeps in its own key management service so that Anthropic encrypts its data with it. Enterprise Frontier Safeguards (beta) is one way to get CMEK on Claude Platform. When that service can't be reached, requests can succeed for up to another hour, and then requests to the workspace fail. On the Messages API the failure is a 503 error carrying `cmek_key_unreachable`, and these requests can be retried.

The handler should check for that status and code, hold the message and resend it later. Meanwhile, someone needs to restore access to the key management service.